`CLAUDE_CODE_SUBPROCESS_ENV_SCRUB` is an environment variable that affects how Claude Code treats exclusions from Bash sandboxing on Linux and WSL2. While it is set to `1` on those platforms, Claude Code ignores the `sandbox.excludedCommands` list. That list normally names command patterns, such as `docker compose *`, that run outside the sandbox with no limits on writes or network connections.